`Access restricted by network policy. Contact IT Administrator.` is the message that comes with an HTTP 403 when a script in a Claude Managed Agents (beta) cloud sandbox with `limited` networking calls the Messages API using a key from another Claude organization, such as a company's second one. The error does not mean that the key is invalid or that `api.anthropic.com` is missing from the allowed hosts. Before December 14, 2026, the Claude API still accepts this call, so it should be moved out of the sandbox ahead of that date.